To authenticate Claude Code with mTLS (mutual TLS), point it at two files: a client certificate and a client private key. The certificate path goes in `CLAUDE_CODE_CLIENT_CERT` and the key path in `CLAUDE_CODE_CLIENT_KEY`. If the key is encrypted, add its passphrase through the optional `CLAUDE_CODE_CLIENT_KEY_PASSPHRASE`. Under the `env` key of a `settings.json` file, write absolute paths, because no shell expands `~` or `$HOME` there.

```json
{
  "env": {
    "CLAUDE_CODE_CLIENT_CERT": "/home/you/client-cert.pem",
    "CLAUDE_CODE_CLIENT_KEY": "/home/you/client-key.pem"
  }
}
```